A firm that tracks costs by client-matter number or WBS code can see its Claude Enterprise spend along those lines by adding the codes as project tags. Choose tag names and values knowing that everyone in the organization can see them. The totals may differ from the invoice, some Claude products are left out, and tags have no effect outside projects. The feature, in beta and open to eligible organizations, is Spend by project, located in Organization settings > Usage.